Extra care in cross-matter settings is prompted in Anthropic's commercial-legal plugin (claude-for-legal repository) when a matter is marked heightened, one of three confidentiality levels alongside standard and clean-team. Each matter is also sorted into one of seven categories:

```
vendor MSA | customer agreement | NDA | SaaS subscription | amendment | renewal | other
```

Both choices are made during the intake interview that the `matter-workspace` skill runs for a new matter.